**When a Go module's code lives on a different host than its import path**

A Go module can have its code stored on a host other than the module's own host, and that matters when repairing a failed download in an Anthropic-hosted Claude Code cloud environment set to **Limited** network access. The code's host has to be allowed as well, so enter it in the environment's **Allowed domains** field. To run the setup script you edited to set `GOPRIVATE`, begin a new session, and try the download again there.